Within Anthropic's Claude for Financial Advisors plugin, the alts-brief skill has an "Alts % vs. target" flag. It measures alternative investments as a share of household assets under management (AUM) against the target in the investment policy statement (IPS), and it flags meaningful drift whether the household is above or below that target. The skill tells Claude to prefer an allocation percentage reported by a platform over one it computes, and to note where the target came from.